**One refusal, then refusals all the way down**

A user's third message to `claude-fable-5-1` is refused on the Claude API. The fourth and fifth messages are refused too, though they ask about something else. The application is resending the whole conversation to that model with the third message intact, and a history containing it draws a refusal each time. The culprit is the declined turn. Drop it or reword it, or, if a retry succeeded on a different model, keep the conversation there. An application using a message thread should open another thread instead.